**Handling failures beyond the three listed batch results codes**

Error handling that checks only for `organization_on_hold`, `cmek_key_disabled` and `claude_code_key_creator_not_member` is incomplete when downloading Message Batch results from the Claude API. Those values of `error.details.error_code` are the ones listed for `GET /v1/messages/batches/{message_batch_id}/results`, yet the request can fail in other ways as well. Like any method in the API, Retrieve Message Batch results can also respond with the general HTTP errors, so client code needs a path for those too.